The background worker of a travel-planning site hangs now and then. It checks on a Claude Managed Agents session using a Python loop written with `requests`, and each call passes `timeout=(5, 60)`. The developer took that to mean a call gives up after about a minute, yet one has been stuck far longer without raising an error.

That setting does not cap total call duration. It is a per-chunk read timeout, and the clock resets on every byte received. A response that trickles in keeps resetting it and can block forever. Moving to `httpx` changes nothing here, because `httpx.Timeout(120)` is per-chunk in the same way.

The preferred route for polling session events is the SDK's `client.beta.sessions.events.list(session_id=session.id)`. If the hand-written loop stays and needs a hard deadline, track `time.monotonic()` at the loop level and bail out explicitly, or wrap the call with `asyncio.wait_for()`.